**Q: I've handled wage claims for years and always assume FLSA back pay gets doubled unless the employer proves otherwise. Does the wage-hour-qa skill in Anthropic's claude-for-legal repository start from the same place?**

It does. The skill, in the employment-legal plugin, states that liquidated damages under 29 U.S.C. §216(b) equal the unpaid back-pay amount, which doubles it. The exception it gives comes from 29 U.S.C. §260: the employer must prove, to the court's satisfaction, that the violation was in good faith and based on reasonable grounds to believe it was not a violation. Because the employer bears the burden of avoiding liquidated damages, the skill's default assumption is that they apply.